A bookkeeper handles ticket sales records for two venue companies that both use quinbook. She has two practical questions before connecting Claude: which account she signs in with, and whether one connection can serve more than one company. According to its Claude marketplace listing, the Quinbook plugin uses OAuth login with the user's own quinbook credentials. OAuth is the sign-in method, and the account is the one she already has in quinbook. On her second question, the listing describes the Quinbook plugin as multi-tenant, meaning that it can work with more than one company, and it names the mechanism for this: `me_switch_company`. So she adds the plugin to Claude, signs in through OAuth with her own quinbook credentials, and relies on `me_switch_company` for working across the companies.